# Reply to a proposal to merge three self-hosted Claude Managed Agents deployments

The proposal would fold our three deployments into one and give each former deployment its own environment. Today one deployment serves customer Larch, one serves customer Alder, and one runs our internal release agent, whose workers (the programs that run an agent's shell and file tools) can reach build systems that only release engineers may use. I recommend against the merge.

**An environment is not the boundary the proposal assumes.** Self-hosted Claude Managed Agents isolates at the deployment. Each one is meant for one tenant at one trust level, and environments inside it do not keep trust levels apart.

**What the merge would open.** The server API key would reach all three environments. Any caller with a role could also run a session in any of them. A Larch caller could start a session in the release environment and have the network and files that those workers reach. The same reasoning applies to trusted and untrusted code, which also belong in different deployments.

**What cannot be shared.** The savings in the proposal come from pooling the very things that separate deployments each need:

| Resource | Requirement |
| --- | --- |
| Database | One per deployment |
| Server API key | One per deployment |
| Workers | A separate set per deployment |

A deployment for a trust level is set up the same way as one for a tenant, so the release agent's deployment follows this table too. Where the deployments use a secret manager, their secrets have to stay apart there as well.